Two jobs land on Amara's desk in the last days of close. Her director wants to know what drove marketing spend past budget, and the cash account has to be tied to the bank statement. The Finance plugin for Claude includes a skill, a written procedure for one task, for each job. With the plugin added, she types the skill's name after a slash in any chat.

```
/variance-analysis
```

This one decomposes financial variances into drivers, with narrative explanations and waterfall analysis, which answers the director's question.

```
/reconciliation
```

The second reconciles accounts by comparing general ledger (GL) balances to subledgers, bank statements, or third-party data, which fits the cash account.